Timing matters for a pipeline that changes Claude's plugins in Slack, because people may be working with Claude when it runs. A running session in an affected channel can be ended and replaced by a new one, which interrupts the work. The trigger is an update to the plugin list of a Claude Tag Bundle that the channel uses, a Bundle being what loads plugins into Claude's sessions. Such updates go through the Claude Tag API (beta, restricted to Claude Enterprise organizations).